**Q: I'm new to managing my Anthropic organization with Terraform. Is there a way to list our access groups from a configuration?**

Yes. The Anthropic Terraform provider includes a data source named `anthropic_rbac_groups`, which returns your RBAC (role-based access control) Groups. The results arrive in `items`, a read-only attribute list in which each entry describes one group.

`terraform init` installs the provider from the Terraform Registry for any configuration that uses `source = "anthropics/anthropic"`, the only official source address. A provider runs with access to your Anthropic credentials, and one installed from any other address could read them. The provider is in public beta, so breaking changes may require updates to your configuration as development continues.